**RollupRule: required fields**

RollupRule is the TRES Finance object that defines which sub-transactions a rollup rule aggregates. According to the tres-rollup-rules skill in the TRES Finance plugin for Claude Code, it has five required fields: `internalAccountId` (an integer identifying the wallet), `assetId` (the asset key), `platform` (an enum), `balanceFactor` (INFLOW or OUTFLOW) and `fees` (INCLUDE, EXCLUDE or ONLY).

```json
{
  "internalAccountId": 123,
  "assetId": "ethereum_native",
  "platform": "ETHEREUM",
  "balanceFactor": "OUTFLOW",
  "fees": "ONLY"
}
```